Fifteen days to fix a breach is the recommended request when a vendor contract allows immediate termination for the customer's material breach. Without such a cure period, and with "material" left undefined, the customer could be cut off from its data in the middle of a project. The suggested wording is "...upon written notice and Customer's failure to cure such breach within fifteen (15) days." The worked SaaS example for the contract-review skill in Anthropic's Small Business plugin rates this clause a yellow flag, one to negotiate if possible.